**`Contact` in the salesforce-api skill reference**

`Contact` is a Salesforce sObject, meaning an object type that the REST API reads and writes. The salesforce-api skill reference in the claude-tag-plugins repository lists its common fields as `FirstName`, `LastName`, `Email`, `Phone`, `Title`, `AccountId`, `OwnerId` and `MailingCity/State/Country`, the last being shorthand for the mailing location fields. A SOQL child subquery can pull contact emails alongside their accounts:

```
SELECT Id, (SELECT Id, Email FROM Contacts) FROM Account
```